To send traces back to the standard address of an Anthropic OpenTelemetry destination, which is its base `endpoint_url` followed by `/v1/traces`, an update clears the custom traces URL by setting it to `null`. At creation time, `null` and omission mean the same thing. The destination's registered headers survive when this custom URL is the only thing that changes. The setting is `traces.endpoint_url`, part of the `anthropic_telemetry_destination` resource in the Anthropic Terraform provider.